**The Document group of Server Card hosting checks**

**Document** is a group of four checks in the MCP Inspector's **Server Card Hosting Checks** report: Reachable, Schema, Media type and HTTPS. They examine a Server Card, the static JSON document describing a remote MCP server, which the web client has supported since version 2.21.0. Reachable passes on a 2xx response to a plain `GET`. A response of `400`, `404`, `405`, `406` or `410` is read as meaning that no card is offered, and the rest of the checks are skipped.